**Q: Claude Code says "Remote Control is only available when using Claude via api.anthropic.com." and that's the whole message. A coworker's version goes on to name a variable. Why is mine shorter?**

The difference comes from the version. Before v2.1.219, Claude Code printed only that first sentence. From v2.1.219 on, a second sentence explains what routed the session elsewhere:

```text
Remote Control is only available when using Claude via api.anthropic.com. CLAUDE_CODE_USE_BEDROCK is set, so this session is using Amazon Bedrock — unset it (or run in a shell without it) to use Remote Control.
```

Either way the meaning is the same. Remote Control needs a session that talks to the Anthropic API directly, and yours isn't doing so.